`unsupportedApis` is a list on the object that the Zoom Apps SDK's `zoomSdk.config()` returns. It shows which of the requested capabilities are unavailable in the current Zoom client version. The Zoom plugin's zoom-apps-sdk migration guide advises checking it after `config()` and degrading gracefully when a capability appears there.

```javascript
const config = await zoomSdk.config({
  capabilities: ['authorize', 'getMeetingContext', 'newFeature'],
  version: '0.16'
});

if (config.unsupportedApis.includes('newFeature')) {
  console.log('newFeature not available in this client version');
  // Graceful degradation
}
```